A developer whose Zoom WebSockets event subscription misbehaves may be unable to locate the WebSocket URL, may see the client disconnect and reconnect in a loop, or may receive no events at all. Quick diagnostics for those three situations appear under the headings "Where Is the WebSocket URL?", "Disconnects / Reconnect Loops" and "No Events Received". They make up the "Common Issues" troubleshooting guide in the WebSockets skill of the partner-built Zoom plugin for Claude, which is published in Anthropic's knowledge-work-plugins repository on GitHub.